**Q: I went looking for a ZDR checkbox during Claude Platform on AWS onboarding. Isn't it something I just switch on, after which every model is covered?**

Zero Data Retention (ZDR) is available on request: contact your Anthropic account representative to have it enabled for your organization. In general, Claude Platform on AWS follows the same data retention policy as the first-party Claude API.

The second half of your assumption needs correcting. A ZDR arrangement might not apply to every model. Covered Models, a group that includes Claude Opus 5.6, require 30-day data retention unless your organization qualifies to use them under ZDR. Your account representative can tell you whether it does.